A homework helper app gets questions ranging from one-step arithmetic to multi-step word problems. On an earlier Claude model, the developer guessed each question's difficulty and assigned it a reasoning allowance by hand. That was extended thinking, the manual `budget_tokens` mode found on earlier models. Now she is moving to Claude Haiku 5.5 and wonders what replaces her guesswork.

Claude Haiku 5.5 supports adaptive thinking, in which the model itself decides how much to think. It is on by default. A developer steers it with the `effort` parameter, which controls thinking depth.

On the Claude API, `effort` defaults to `medium` for Claude Haiku 5.5, so a request to `claude-haiku-5-5` that sets no value runs at `medium`. If she wants a different depth of thinking, `effort` is the setting to change.